Each month Rashid, an operations analyst, asks Claude Code to write fresh code that converts supplier spreadsheets into his company's format. He then checks the result by hand, because the conversion must come out the same way every time.

A script bundled in an Agent Skill suits this job. A skill is a directory with a SKILL.md instruction file, and executable code can go in its `scripts/` subdirectory. Scripts are particularly useful in three cases:

- environment validation
- data transformations that need to be consistent
- operations that are more reliable as tested code than as generated code

Rashid's conversion falls under the second and third. He tests one conversion script, saves it in `scripts/`, and tells Claude in SKILL.md to run the script, not read it. The script's contents stay out of Claude's context, and only its output consumes tokens.